**Q: What would a slash command for handling a whole pull request look like, from fetching it to giving a verdict?**

The command-development skill in plugin-dev (anthropics/claude-plugins-official) calls this the "Workflow Pattern". The command takes a PR number as `$1` and allows the `gh` command plus the Read tool:

```markdown
---
description: Complete PR workflow
argument-hint: [pr-number]
allowed-tools: Bash(gh:*), Read
---

PR #$1 Workflow:

1. Fetch PR: !`gh pr view $1`
2. Review changes
3. Run checks
4. Approve or request changes
```

Step 1 uses inline bash, the `!` followed by a backticked command, to fetch the pull request with `gh pr view`. The remaining steps are instructions for Claude: review the changes, run checks, and either approve or request changes.